The Claude Cookbook tutorial on Programmatic Tool Calling (PTC), the Claude API capability where Claude's code calls tools in the code execution environment, printed three metrics for its agent run: API calls to Claude, total tokens used and total elapsed time. Published November 24, 2025, it derived the printed call count in Python by counting assistant messages in the conversation history `conversation_ptc`:

```python
len([m for m in conversation_ptc if m['role'] == 'assistant'])
```

For the PTC run on `claude-sonnet-4-6` this expression gave 3. The tutorial's later comparison table, which used the variable `api_count_with_ptc`, listed 4 calls.